The agent toolset supplies a Claude Managed Agents agent with eight built-in tools for use in its sandbox, the environment where the session's tool calls run. They are bash, read, write, edit, glob, grep, web fetch and web search. A separate feature, async tools in Claude Managed Agents, concerns timing. It allows the agent to continue its work and to respond to your messages during the period when its tool calls are still running.